**No need to retype your preferences from a text file**

Before her company switched Claude Desktop to a new third-party (3P) configuration, Hana, a financial analyst, pasted her standing instructions and everything Claude remembered about her reports into a text file. She planned to retype it all afterward.

If the automatic copy of earlier third-party sessions is on for her deployment, that work is mostly unnecessary. The copy brings what Claude Desktop stored on her computer under the earlier third-party configuration, including her memory and her global instructions. New tasks use both right away.

Two conditions matter. If Hana had paused her memory, the copy doesn't bring it. And if she already wrote instructions under the new configuration, those instructions are kept.